As a partner, how do I add linked billing to my product? I'm guessing Anthropic has to look at our app before launch.

Usually, yes. Linked billing, which is in beta, lets your customers pay for Claude usage in your product from their own Claude Platform organizations without sharing an API key. To support it, read the docs first and then create an OAuth app in the Claude Console. Anthropic reviews that app before it goes live, with one exception: the review doesn't apply if your organization has invoiced billing. A partner without invoiced billing should expect the review to come between creating the app and going live.